A hand-written patch to Anthropic's Python library survives when the code is generated again, although it may run into merge conflicts with what the generator changes. The risk exists because a generator produces most of the code in the Anthropic SDK for Python. Contributors to anthropic-sdk-python can count on two places whose contents the generator will never modify, namely the `src/anthropic/lib/` directory and the `examples/` directory.